**The `sub` claim and the subject prefix**

The `sub` claim of every Claude Tag identity token begins with your subject prefix and ends with the ID of one agent, where an agent is Claude's identity in one Slack channel. The prefix has this form:

```text
wimse://identity.anthropic.com/org/<your organization ID>/agent/
```

A channel's full subject can be copied from its **Advanced** tab. Agent IDs are not permanent; one changes, for example, when a Slack channel is deleted and recreated.